A Go application whose Anthropic SDK calls an MCP tool won't get trace context passed to the MCP server by the MCP SDK on its own, and the same applies in TypeScript, Java, Ruby, and PHP. In Python (the `mcp` package, version 2.0 or later) and C# (the `ModelContextProtocol` package), the client library passes it. A server that reads the context can place its OpenTelemetry spans under the Anthropic SDK's tool span, which is current during the call. The context travels to the server in `_meta`.